**Comparing Claude Code fast mode on the two Google Cloud providers**

Claude Code can reach Claude through Google Cloud's Agent Platform or through Claude Models on Google Cloud (Anthropic managed). Both offer fast mode, the higher-priced, lower-latency configuration toggled with `/fast`, but the models and versions differ.

| | Agent Platform | Claude Models on Google Cloud (Anthropic managed) |
| - | - | - |
| Models with fast mode | Opus 5.6, Fable 5.2 | Opus 5.5 and later, Fable 5.2 |
| Claude Code version | v2.1.322 or later for Fable 5.2; v2.1.354 or later for Opus 5.6 | v2.1.352 or later; v2.1.354 or later for Opus 5.6 |
| Code tab of Claude Desktop | Opus 5.6 runs at standard speed | Fast mode isn't available |
| `/fast` from a model without fast mode there | Switches to Opus 5.6 or Fable 5.2 | Switches to Opus 5.5 |

If you want Opus 5.5 in fast mode, the Anthropic-managed provider is the one of the two that supports it. Opus 5.6 and Fable 5.2 work on either, though Agent Platform also requires the global region or the US or EU multi-region, and in the terminal you select the model in `/model` before running `/fast`.

One behavior is shared. Saving `"fastMode": true` in user, project, local, or managed settings does nothing on either provider. Interactive users run `/fast` in each session. Non-interactive runs pass a supported model with `--model` and fast mode with `--settings`, as in this command for the Anthropic-managed provider:

```bash
claude -p "Summarize this project" --model claude-opus-5-5 --settings '{"fastMode": true}'
```